**Skills, memory stores and Bash on a Mac worker**

An agent with skills needs one extra line in its system prompt when a Mac serves its Claude Managed Agents self-hosted sandbox (beta): the full path of the worker's working directory. Using memory stores calls for preparing the macOS host first. Commands from the bash tool go to `/bin/bash`, the system Bash 3.2, whatever newer version Homebrew has added. As for the directory, `/workspace` can't be made on the read-only root volume, so the `ant` worker uses `~/workspace`:

```bash
mkdir -p ~/workspace
echo ~/workspace   # full path for the system prompt
ant beta:worker poll --workdir ~/workspace
```